**Can every uploaded file just go in a `document` block?**

*Hi! To keep my code simple, I wrap each Claude Files API upload in a `document` block, whether it's a report or a screenshot. The screenshots fail, though.*

No, the block type has to fit the file. When the type of the referenced file doesn't match the content block that holds its `file_id`, the request fails with a 400 invalid file type error, and an image file placed in a `document` block is exactly that mismatch.

In a Messages API request, a `file_id` can appear in a `document`, `image` or `container_upload` block. Send your screenshots in `image` blocks, and have your code choose the block from each file's type rather than using one block for everything.